**Q: Import paths for the Claude batch request types in Python?**

The Anthropic Python SDK keeps the two types for the Message Batches API in separate modules:

```python
from anthropic.types.message_create_params import MessageCreateParamsNonStreaming
from anthropic.types.messages.batch_create_params import Request
```

`Request` represents one item in the batch and combines a `custom_id` with `params`. `MessageCreateParamsNonStreaming` is the type used for those `params`, the Messages API settings such as `model`, `max_tokens` and `messages`.

The paths look alike, so compare them closely. `MessageCreateParamsNonStreaming` comes from `message_create_params`, directly under `anthropic.types`. `Request` sits one level deeper, in `batch_create_params` under `anthropic.types.messages`.